Model reasoning is named in only one of the three categories that can go into customer-owned storage, the bucket in your own cloud account used by the Enterprise Frontier Safeguards (EFS) beta. It isn't listed for Transcript, the readable prompt-and-response copy, and it isn't listed for Safety Correspondence. It is stored with prompts and responses, encrypted in Anthropic's format, as part of Sealed Safety Data.